A print shop's shipping-label provider tells customers to log in with the API key as the user name and to leave the password empty. The developer was about to encode the login header by hand so that Claude could call the service.

A `basic` credential in a Claude Tag Bundle handles this, because it sends a username and password using HTTP Basic authentication. In the Claude Tag API (beta, Claude Enterprise organizations only), its two fields, `username` and `password`, are both required and both secret. Certain services expect their API key in `username`, and `password` may be an empty string. The `auth` object for this provider is:

```json
{
  "type": "basic",
  "username": "YOUR_API_KEY",
  "password": ""
}
```

The `password` field stays in the object even though it is empty. Responses omit both values.